Set Workspace Rate Limits is a Claude API endpoint that sets or clears rate-limit overrides for one rate-limit group in a workspace. Its method is `POST`, and its path carries two parameters, `{workspace_id}` and `{rate_limit_id}`. Both operations, setting an override and clearing one, go through this same endpoint.

```
POST /v1/organizations/workspaces/{workspace_id}/rate_limits/{rate_limit_id}
```